**Which MCP server a static bearer vault credential targets**

The URL of the MCP server that a static bearer credential authenticates against is the only detail Terraform exposes for that part of an Anthropic vault credential's authentication configuration. It is a String named `mcp_server_url`, and the schema marks it Sensitive. In the public beta Anthropic Terraform provider, this lone field belongs to `auth.static_bearer` on the `anthropic_beta_vault_credential` data source.

```
auth.static_bearer.mcp_server_url
```